Charts, custom pickers with search and live dashboards require iframe-based MCP app widgets, which depend on the `@modelcontextprotocol/ext-apps` package. A lighter need, such as having the user confirm, enter a value or pick from a list during a call, is met by elicitation, the Model Context Protocol (MCP) feature in which the host renders a native form; it should be paired with a capability check and fallback. A tool that needs neither simply returns text or JSON. These recommendations come from `build-mcp-server`, a skill in Anthropic's mcp-server-dev plugin.